A 76% preference rate among users decided which model would write messages on a high-volume sales platform. The models had been compared blind on accuracy, clarity, relevance and tone, in an evaluation designed by AI Product Lead Tyler Phillips, and the company had entered it with cost concerns tied to how many messages it handled. "Haiku had the highest preference rate by far," Phillips said. According to Anthropic's customer story, the winner was Claude 3.5 Haiku and the company was Apollo.